Players of a tabletop role-playing companion see Claude's dungeon descriptions unfold on screen, and the campaign journal must also store each complete reply. The developer's C# loop already handles the events and lacks only the finished object at the end.

In the Claude API C# SDK, `.CollectAsync(aggregator)` solves this when chained onto the streaming call. The aggregator, a `MessageContentAggregator`, gathers the events during the very `await foreach` pass that displays them:

```csharp
var aggregator = new MessageContentAggregator();
await foreach (RawMessageStreamEvent streamEvent in client.Messages.CreateStreaming(parameters).CollectAsync(aggregator))
{
    // handle each event for the screen
}
Message message = aggregator.Message();
```

`aggregator.Message()` goes after the loop and returns the final `Message` for the journal. Adding `.Aggregate()` as well would be a second pass and therefore a second request. Streams from `client.Beta.Messages` use `BetaMessageContentAggregator`.